**Asking Claude about a "Heads up" note in Claude Code**

The main agent in a Claude Code session can't see notes from the opt-in "You should know" mod (v2.1.287 or later) until you pass one along. Start by picking **Learn more**, which shows a brief explanation below the note. From there, **Understood** closes it and records the topic as known, whereas **Dismiss** closes it and leaves the topic unmarked. To get the note quoted into the prompt input, ready for your question before sending, choose **Chat in main session**.